`programs.efs.features.data_retention_exemption.status` must read `active` in a Claude API user profile before a platform moves that end customer, a customer who applied to Anthropic for zero data retention (ZDR), into its ZDR workspace:

```json
{
  "programs": {
    "efs": {
      "features": {
        "data_retention_exemption": {
          "status": "active"
        }
      }
    }
  }
}
```

A different value, or no status at all, leaves every one of the customer's requests in the workspace with 30-day retention. Even with `active`, an end customer that serves Claude to its own customers has only its internal use moved.